**Could you give me real numbers for the Claude API credits that come with a Claude Team plan? We have a mix of Standard and Premium seats and I'd like something concrete to compare against.**

Anthropic's own example uses a mixed team. With three Standard seats and two Premium seats, a Claude Team plan receives $260 a month in Claude API credits, held as one pooled balance for all five seats. If that team adds another Premium seat, the next cycle's credits rise to $360, an increase of $100. The rise arrives in the next cycle because the pool is calculated from the seats on the plan each time credits are deposited. Whatever the mix of seats, the pooled monthly balance is capped at $500.